**Signing in leads to a settings page**

Contract developers at a games studio were given a role meant purely for coding. When Darius signs in to Claude, he sees his settings page with no conversation window, and he assumes his account setup failed.

Nothing failed. In Claude Enterprise, chat is a capability of custom roles, the permission sets applied to members whose role is "Custom." Members whose role doesn't grant chat don't see Claude's chat interface and land on their settings page at sign-in. Other products the role grants, such as Cowork or Claude Code, remain accessible from that settings page and from the relevant apps, so Darius can work in Claude Code.

Chat is enabled by default in all custom roles, so this only comes up when someone intentionally toggled it off. To give the contractors chat, the administrator turns it back on in their role.